Dmitri, a graduate student in hydrology, wrote a Rust function that calls Claude and returns only the reply's text as one string. His chatbot can no longer see requests to run his river gauge tools, because the function throws them away.

In the Rust client from the Model Context Protocol (MCP) tutorial "Build an MCP client", the helper that calls Anthropic's Messages API does no filtering. When the HTTP status is a success, `request_model` parses the body into a `MessagesResponse` and returns the reply's content blocks untouched:

```rust
let parsed: MessagesResponse =
    serde_json::from_str(&body).context("Unable to parse the Anthropic response")?;
Ok(parsed.content)
```

The return type is `Result<Vec<Value>>`. The caller, `process_query`, collects the text blocks, gathers the `tool_use` blocks (requests to run a tool) and appends the assistant's blocks to the history exactly as they arrived. Dmitri should move his text extraction there.